The `headers` field and the `headersHelper` command supply the HTTP headers that Claude Code sends with a plugin archive download, and they can be set on a marketplace `url` source or on a plugin entry. They don't follow a redirect to another origin, where origin means the scheme, host, and port. Once a download is redirected off the archive URL's origin, the redirected request carries no `headers` values and no command output from either place.